Stored values that disagree with the repository get overwritten, and stored values that the repository never mentions get cleared. That is how Claude's settings on Slack channels are made to match a configuration file, with the reply mode (how Claude participates in a channel) and a restricted runner pool environment (usable by only some members) handled as exceptions. The process is a Claude Tag settings sync from version control, run through the beta Claude Tag API for Claude Enterprise organizations only. It carries a warning: Claude's running sessions can end, and Claude can begin answering in new places.